**Creator-only access for `developer` and `user`**

`developer` and `user` callers on a self-hosted Claude Managed Agents server see and change only the agents, skills, sessions, vaults, and memory stores that they created, and they can't share one with another caller or a group. Another creator's resource is left out of lists, and requesting its ID gets the answer that an unknown ID would get. Resources made with the server API key before single sign-on was turned on are hidden the same way. `admin` sees and changes everything.